Spam entries on a charity's online guestbook are hidden silently, and nobody ever reads why. Still, each flagged entry comes back from Claude with a sentence or two of reasoning, which the developer's code discards.

That text is output the charity pays for. In a Claude content moderation system, output tokens can be reduced further by removing the `explanation` field from the JSON response that Claude is asked to return. The format part of the prompt then shrinks to two fields:

```text
Respond with ONLY a JSON object, using the format below:
{
"violation": <Boolean field denoting whether the message should be moderated>,
"categories": [Comma-separated list of violated categories]
}
Do not include markdown formatting or code fences in your response.
```

There is a trade-off. The `explanation` field is what lets an application tell users why a message was flagged, so a product that gives such feedback has a reason to keep it.